Who can link a cloud account when the Verification Portal for Claude Platform refuses you? That depends on the refusal. An admin of all the organizations linked to yours in the portal, or Anthropic support, is the route for “You have view-only access here”. The other refusal starts with making sure that you're signed in to the organization you mean to link from, followed by **Try again** if you hold a role that can link accounts, or a request to someone who does. That one reads “Admin access needed”.